An agent's command that contains `!` or a tab should reach the shell intact, so a custom sandbox image for self-hosted Claude Managed Agents workers builds in the same shell settings as a local experiment. Order matters in the Dockerfile: the following block, including its final check, precedes any `USER` line.

```dockerfile
ENV histchars=
RUN printf '\nset disable-completion on\n' >> /etc/inputrc
ENV INPUTRC=/etc/inputrc TERMINFO=/etc/terminfo HISTFILE=/dev/null
RUN test -r /etc/terminfo/d/dumb
```

The variables are `histchars`, `INPUTRC`, `HISTFILE`, and `TERMINFO`. As written, `TERMINFO` suits Alpine with `bash` installed, and other bases use a different directory.